When Claude retrieves a firm's Addepar portfolio data for a user, what comes back is meant to stay within what that user is authorized to see. The feature that helps limit retrieval in this way is called permission-aware access, according to the Claude marketplace listing for Addepar MCP, Addepar's connector for investment professionals.